**Q: Does the Inference hooks test button exercise uploads too? We want to check files with Claude Enterprise.**

It doesn't. **Test connection** sends a synthetic test prompt and no file frame, the kind of request your server handles for file checks, which are in beta. Getting an allow or deny back therefore proves one thing: your AI security server answered. Two questions stay open after a passing test. One is whether the server inspects file frames at all, and the other is whether it accepts large request bodies. Confirm both separately before you rely on file checks.